An average of 70% weekly active usage across customer organizations is the adoption figure Anthropic's case study gives for one Claude customer. Deep research and workflow orchestration are named as examples of the use cases behind it, since they helped the product move from team to team. The product is Dust, a shared workspace for human-agent collaboration made by a European startup.